**Does my custom install name matter only during setup?**

*I named a new Claude Enterprise MCP tunnel stack `mcp-tunnel-3` because `mcp-tunnel` was taken. Can I paste later commands unchanged once it's up?*

No. For that install, `mcp-tunnel-3` takes the place of `mcp-tunnel` in each step and command, both in setup and later. The substitution applies to the new install only, so commands for the original install stay as they are.

What the name labels depends on your deployment tool:

| Tool | What gets the name |
| --- | --- |
| Helm | The release and the namespace |
| Argo CD | The Application and its namespace |
| Docker Compose | The deployment directory, which holds `docker-compose.yaml` |